The YAML frontmatter of an Agent Skill is enclosed by two `---` lines and holds the Skill's `name` and `description`, which Claude uses as discovery information. Here is the frontmatter for a Skill named `pdf-processing`:

```yaml
---
name: pdf-processing
description: Extract text and tables from PDF files, fill forms, merge documents. Use when working with PDF files or when the user mentions PDFs, forms, or document extraction.
---
```